Next quarter a freight broker's engineering team will move its carrier-guide assistant from Amazon Bedrock to Microsoft Foundry. The assistant shows dispatchers which guide each answer came from, and the team lead asks whether that capability survives the move or depends on a preview.

The capability is Claude's search results feature: `search_result` content blocks, which let Claude cite developer-supplied text by its `source` and `title`. The feature is stable, not beta, on each of these platforms:

- Claude API
- Amazon Bedrock
- Amazon Bedrock (bedrock-runtime)
- Claude Platform on AWS
- Claude Models on Google Cloud (Anthropic managed)
- Claude Models on Google Cloud (Google managed)
- Microsoft Foundry

Both the old and the new home are on the list, so the team can keep its design. Search results is also eligible for ZDR (zero data retention), with restrictions that apply to Covered Models.